The xlsx-author component is part of the Statement Auditor plugin in the Claude marketplace. It produces a .xlsx file on disk in headless fashion, instead of driving a live Excel workbook. The listing gives its intended setting as "managed-agent sessions with no open Office app," where xlsx-author writes the spreadsheet as a file.